How can a platform owner let staff build their own AI helpers and still see what is going on? Cox Communications' method, as Head of AI Eric Pace described it in Anthropic's June 25, 2026 Q&A, has two parts. Employees using Claude Code get guardrails and are told, "so long as you stay in this frame, happy hunting." Cox also proxies all the calls through its own gateway, so, according to Pace, it has visibility into everything they are doing. On choosing a tool, his advice turns on comfort with an IDE, the integrated development environment that programmers work in: "If you're comfortable in an IDE, use Claude Code; if not, Cowork will get you there." Cowork offers agentic capabilities for non-technical knowledge work.